Autonomous work by Claude Fable 5.2 can stall on a validation rule such as "stop and review at the first error", or on approval requests for routine steps. Telling the model to act more freely lacks the detail it needs. Two specific edits address this: spell out which routine steps require no approval, and narrow or delete the stopping conditions that serve no need. Neither edit replaces a confirmation step of the developer's own for risky or irreversible actions.